A junior analyst at a small advisory firm spends her weeks moving between valuation work, company comparisons and checking slides before they go to clients. She wants to know whether one add-on for Claude covers that whole spread of tasks. Financial Analysis, a plugin in the Claude marketplace, is aimed at that range. Its listing describes it as "Core financial modeling and analysis tools: DCF, comps, LBO, 3-statement models, competitive analysis, and deck QC." DCF stands for discounted cash flow, and comps refers to comparable company analysis. The six items match her routine, from building models to checking decks. To get it, she opens the Financial Analysis listing at claude.com/marketplace/plugins/financial-analysis and selects Add to Claude, which opens in a new tab.